"Self-hosted Claude Managed Agents" refers to the entire Managed Agents service operating on your own infrastructure. The phrase should not be confused with "self-hosted sandbox." A self-hosted sandbox is one of the options for an environment, the configuration that determines where sessions (running agent instances) execute, and the other option is an Anthropic-managed cloud sandbox. Claude Managed Agents is in beta.